**Our bootstrap server returns a URL on another host and Claude Desktop acts like it never received it. Why?**

Check whether the key is labeled "Origin-pinned". In Claude Desktop on third-party (3P) deployments, a URL that a bootstrap server delivers for such a key must share the origin of `bootstrapUrl`, the HTTPS endpoint that the app fetches its per-user configuration from. A URL on a different origin is dropped.

You have two ways around it. Setting `bootstrapOidc`, which names your organization's OpenID Connect identity provider for the bootstrap sign-in, lifts the limit. Alternatively, set the value in an MDM profile, the local configuration file or the Enterprise Admin Console, where the limit does not apply.